**Q: Newer Claude models always cost more to run, right? We've stayed on an older version to keep spend flat.**

Often it's the reverse. Across the upgrades Anthropic measured, moving to a newer Claude model cost up to 40% less on typical workloads and up to 87% less per solved task on a coding benchmark. On SWE-bench Pro and Terminal-Bench 3 there was no quality loss, most upgrades showed a gain, and latency was neutral.

The saving isn't guaranteed, though. Two of the upgrades cost more in some tests, and Claude Fable 5.2 scored lower on one research benchmark. Run the newer model on your own tasks before switching, and compare cost per completed task instead of price per token.